Fetching the second batch of a day's records from the Claude Code Analytics API, which is part of the Admin API, depends on a token found in the first batch. The earlier response holds an opaque cursor in its `next_page` field, and the client copies that string into the following request. The query parameter that receives it is `page`, an optional string that the first request leaves out. Here `$NEXT_PAGE` holds the copied cursor:

```bash
curl "https://api.anthropic.com/v1/organizations/usage_report/claude_code?\
starting_at=2025-09-08&\
page=$NEXT_PAGE" \
  -H "anthropic-version: 2026-10-21" \
  -H "x-api-key: $ANTHROPIC_ADMIN_KEY"
```